A freelance web developer maintains two online shops for clients. One, a bicycle parts seller, reports trouble with shipping at checkout; the other, a tea merchant, wonders whether its discount codes are eating the margin. Both run on WooCommerce, but one uses Checkout Blocks and the other uses classic checkout.

The plugin WooCommerce Sales & CRO - Automations.app, found in the Claude marketplace, covers both jobs. It includes ten WordPress ecommerce skills. Their topics are conversion rate optimization (CRO), product variations, coupon profitability, and shipping and payment troubleshooting. The troubleshooting applies to Checkout Blocks and to classic checkout, so the bicycle shop's shipping problem is in scope whichever of the two it runs. The tea merchant's question about discount codes falls under coupon profitability.